At a fintech startup, Aisha limited which sites Claude's commands could contact. A developer then opened a session on a freshly provisioned Linux machine, and a shell command reached a site that wasn't on her list.

Her setting probably did arrive. In a Claude Desktop SSH remote session, Claude Code runs on the remote host, and `allowedEgressHosts` reaches that host as Claude Code managed settings. The network and filesystem sandbox that `allowedEgressHosts` and `allowedWorkspaceFolders` produce, though, needs Claude Code's sandbox dependencies on the host. Without them, commands run unsandboxed. Aisha has two measures available. She can install the sandbox dependencies on the Linux machine and have the developer start a new session, and she can have Claude Desktop refuse sessions on hosts where the sandbox can't start.